A `PerfField` in the hillclimb/v2 `state.json` schema describes a runtime field for the eval report to surface. It has an `id` plus an optional `label` and `unit`, and entries go in the top-level `perf_fields` array. Without that array, the renderer uses its default set: `cost_usd`, `in_tokens`, `out_tokens`, `web_searches`, `tool_calls` and `latency_s`.

```ts
{ id: string, label?: string, unit?: string }
```